An online tutoring service wants a sidebar showing which worksheets a student's Claude agent has been given in the current lesson. The Go backend tracks attachments in its own map, which is lost whenever the process restarts.

The platform can answer this directly. In Claude Managed Agents, a file attached to a session (a running instance of an agent) is a session resource, and the Anthropic Go SDK lists them with `client.Beta.Sessions.Resources.List`. The session ID is the positional argument, and the params struct can be empty:

```go
listed, err := client.Beta.Sessions.Resources.List(ctx, session.ID, anthropic.BetaSessionResourceListParams{})
if err != nil {
    panic(err)
}
for _, entry := range listed.Data {
    fmt.Println(entry.ID, entry.Type)
}
```

Entries come back in `listed.Data`. Each one has an `ID` and a `Type`, so after a restart the backend can ask the session what is attached.